Mei sees the order-help instructions sitting in her pet supply project's folders, yet the assistant never uses them. Her project came from `/scaffold-commerce-agent`, and scaffolded projects in the anthropics/commerce-agents setup park unindexed flows under `skills/_staged/<flow>/`. The loader does not read that location; it reads `skills/<flow>/SKILL.md`.

The `/add-commerce-flow` command in the commerce-builder Claude Code plugin handles this by moving the staged directory up one level, here from `skills/_staged/customer-care/` to `skills/customer-care/`. Its general rule is to copy `shopping-agent/skills/<flow>/` or `merchant-agent/skills/<flow>/` from the reference into the project's skills directory unchanged, and a copy already in either place is compared with the reference instead. Mei should know that indexing the flow changes the static prompt. The commerce-prompt-caching skill explains what that costs and when to do it.